The new maintainer of a chess-coaching app finds three possible identities in play. The Python startup code hands the client a function that returns tokens, it also hands over a Google credentials object, and the server has its own Google login. Which one signs the calls?

The SDK client for Claude Models on Google Cloud (Anthropic managed) looks in a fixed order and stops at the first credential it finds:

1. A token provider, meaning a function or token source passed at client creation (`token_provider` in Python).
2. A Google credentials object passed at client creation (`credentials` in Python). The Go SDK doesn't have this option.
3. Application Default Credentials (ADC), such as a `gcloud` login or an attached service account.

Here the function wins. To let the server's ADC identity take over, the maintainer removes both arguments:

```python
from anthropic import AnthropicGoogleCloud

client = AnthropicGoogleCloud()
```